A spreadsheet that runs a macro or sends data out through DDE (Dynamic Data Exchange) once opened in Excel amounts to a supply-chain attack on the person who opened it. For that reason, neutralizing formula-like text in cells is mandatory rather than optional in the tabular-review skill of Anthropic's claude-for-legal repository. CSV files need one further step under the same formula injection defense: RFC 4180 quoting, which escapes embedded commas, double quotes and newlines.